**`Stop`, `StopFailure` and `Interrupt`**

`Stop`, `StopFailure` and `Interrupt` are the Claude Code hook events for the end of a turn, and each matches a different ending. `Stop` fires when Claude finishes responding. `StopFailure` fires when the turn ends due to an API error. `Interrupt` fires when an interrupt ends the turn of the main conversation. A hook, meaning a user-defined handler such as a shell command, is registered under the event name in a settings file's `hooks` object.